**How do I get Claude Code to produce a debug log? I'd like it in my project folder.**

Pass a flag when you start Claude Code from your shell. `--debug` writes a debug log, and `--debug-file <path>` lets you choose where the file goes. To load a mod you're developing and put the log in the current directory, run:

```bash
claude --debug-file ./mod-debug.log --plugin-dir ./first-mod
```

Here `--plugin-dir ./first-mod` points Claude Code at the mod's directory, and the log is written to `./mod-debug.log`. The file gets a line for every module Claude Code loads or refuses, every hook that fails, and every result it refuses.